# Prompts in the Model Context Protocol

The Model Context Protocol (MCP) lets a server offer prompts to the clients that connect to it. A prompt defines a set of user messages and assistant messages that a client can use. The server author writes these messages once, and clients request them when needed.

Prompts are reusable and parameterized. The fixed text keeps the instructions consistent from one request to the next, while variables let each request be customized, for example with the name of the document to work on. This combination is particularly useful for complex workflows in which the AI must receive properly structured instructions every time.

Three standards apply to a prompt that a server exposes. It should be high in quality, it should be well tested, and it should be relevant to the purpose of that MCP server.

## From draft to model input

For a server written in Python, a prompt passes through five stages:

1. The author writes and evaluates a prompt that is relevant to the server's functionality.
2. The author defines it in the MCP server with the `@mcp.prompt` decorator.
3. Clients request the prompt, which they can do at any time.
4. Arguments supplied by the client arrive in the prompt function as keyword arguments.
5. The function returns formatted messages that are ready for the AI model.

The first two stages are authoring work, and the last three describe what happens when a client makes a request. The function decorated with `@mcp.prompt` joins the two halves: it is where the author's tested wording is defined, and its return value is the set of finished messages for the model.